**Moving a managed device to the console by signing in**

On Claude Desktop 2.37337.0 or later, a user can sign in to move a device from its MDM (mobile device management) profile's configuration to the one that administrators edit in the Enterprise Admin Console. Before that sign-in, Claude Desktop on third-party (3P) keeps running on the profile's settings. This behavior applies when the profile holds at least one key outside the app-behavior keys and no key that restricts the deployment mode.